Beta header cleanup in `/claude-api migrate`, the `claude-api` Agent Skill's subcommand for moving to a newer Claude model, removes beta headers that the target model doesn't require. Examples are `effort-2025-11-24`, `fine-grained-tool-streaming-2025-05-14` and `interleaved-thinking-2025-05-14`. It also switches calls back from the beta method, so `client.beta.messages.create()` becomes `client.messages.create()`. Four SDKs spell the switch in their own way:

```text
Go:   client.Beta.Messages.New()        → client.Messages.New()
Java: client.beta().messages().create() → client.messages().create()
C#:   client.Beta.Messages.Create()     → client.Messages.Create()
PHP:  $client->beta->messages->create() → $client->messages->create()
```